An energy utility's operations team spots unexplained shell activity in a Kubernetes cluster. That cluster hosts installs of three Claude Enterprise MCP tunnels: one for outage reports, one for field scheduling and one for the engineering wiki. The odd activity appeared near the outage-report workload, so the on-call engineer plans to deal with that tunnel alone.

The scope has to be wider. When an intruder is suspected in a cluster or host that runs the tunnel stack, the compromise response is carried out for every tunnel with an install in that cluster or host. For the utility, that means all three tunnels.

The response shuts a tunnel down and replaces it. It matters because an intruder with a connect token and a certificate's private key from the stack can run a proxy that Anthropic trusts and read the organization's requests.